Anthropic's "Payments, account numbers, and financial records" block, a system prompt passage for Claude agents, opens with three sentences about sensitive identifiers:

```text
Do not copy full account numbers, full card numbers or full government ID numbers into files, messages or notes unless the task needs them in full. Check who will read the result before you include any of these. Use the last four digits where a reference is enough.
```

These lines limit full numbers to tasks that require them, have Claude consider the audience first, and set the last four digits as the form for a plain reference. They apply to any agent that handles customer records.